# Questions and answers on Google-managed project Data Controls in the Claude API

**How can I see which keys and buckets a Google Cloud project uses with Claude?**
Call the beta endpoint Get Google-Managed Project Data Controls, `GET /v1/organizations/providers/google/projects/{project_number}/data_controls`. Its response gives the project's encryption keys and storage buckets for Claude on Google Cloud's Agent Platform, and it includes the status of every region.

**If I update encryption settings, do I have to resend the storage settings?**
No. An update accepts `cmek`, the customer-managed encryption key control, `storage`, the customer-owned storage control, or the two together. Whichever one you leave out is kept exactly as it is.

**How does the API identify a Cloud Storage bucket?**
It uses two strings, in both `BetaGoogleManagedProjectBucketReference` and `BetaGoogleManagedProjectEffectiveBucket`. The example below uses illustrative values:

```json
{
  "bucket_name": "example-bucket",
  "project_number": "123456789012"
}
```

Here `bucket_name` is the name the bucket has in Cloud Storage. The `project_number` field is the decimal number of the Google Cloud project that holds the bucket, and it is a string even though it contains digits.

**What does `BetaGoogleManagedProjectStorageFailedCheck` mean?**
Buckets go through verification, and this object stands for one check that a verification attempt failed. Each such object describes a single failed check rather than the attempt as a whole.